`betaZodTool`, a beta helper in the Anthropic TypeScript SDK, defines a tool whose input is described by a Zod schema. Its `run` function isn't limited to synchronous code or to string results. It can be declared `async`, and it can return an array of content blocks, such as a base64 PNG image. The `takeScreenshot` function below belongs to the application.

```typescript
import { betaZodTool } from "@anthropic-ai/sdk/helpers/beta/zod";
import { z } from "zod";

const screenshotTool = betaZodTool({
  name: "take_screenshot",
  inputSchema: z.object({ url: z.string() }),
  description: "Take a screenshot of a webpage",
  run: async (input) => {
    const result = await takeScreenshot(input.url);
    return [
      {
        type: "image",
        source: { type: "base64", data: result.screenshot, media_type: "image/png" }
      }
    ];
  }
});
```